**Q: My summarize request to the Claude API came back with no summary. Could `max_tokens` be the cause? I assumed it only limited the visible text.**

It could be. On-demand compaction is the beta feature (header `compact-2026-09-04`) in which you send `compaction: {"type": "summarize"}` and Claude returns a summary block in place of a reply. On that request, `max_tokens` caps the entire call, and any thinking that happens before the summary counts toward the cap. A call that reaches the limit returns no summary at all.

Budget for the thinking and the summary together. A successful call has the stop reason `"compaction"`, so check `stop_reason` before you replace your history. The parameter is `maxTokens` in the Java and PHP SDKs and `MaxTokens` in C# and Go.